**Idle-break gate versus tool dispatch in Claude Managed Agents**

"Idle-break gate" names the check that a Claude Managed Agents client applies to each idle event: keep reading the stream when the idle is `requires_action`, and stop at any other idle. Creating a session with `async_tools={"type": "enabled"}`, which lets the agent keep working while tool calls run, leaves this check exactly as it was. Tool dispatch is the part that moves. The client no longer treats an idle as its cue to answer calls. It handles each call at the moment that call's own event appears on the stream.